# Decision guide: which Anthropic PHP SDK version covers your administrative task?

Find the task, then use at least the version of the Anthropic PHP SDK in which support for it was added.

| Task | Version that added it | Date |
|---|---|---|
| List, read or update Admin API keys | 1.21.0 | 2026-12-14 |
| Filter the API key list by type and principal, or use `key_type` | 1.21.0 | 2026-12-14 |
| Use read-only repositories in Claude Tag Bundles | 1.21.0 | 2026-12-14 |
| Work with IAM user and root user caller types for Amazon Bedrock | 1.22.0 | 2026-12-16 |
| Use `none` for a Workspace's `safeguards_storage` (zero data retention) | 1.23.0 | 2026-12-18 |
| Work with Academy enrollments | 1.24.0 | 2026-12-21 |
| Use `beta` on the Foundry or Bedrock Mantle client | 1.24.0 | 2026-12-21 |
| Create or rename Claude Tag Bundles | 1.25.0 | 2026-12-22 |
| Work with Claude Tag Bundle credentials and domains | 1.25.0 | 2026-12-22 |

One task runs against the usual direction of upgrades. Deleting Admin API keys was part of 1.21.0, alongside reading and updating them, but 1.24.0 removed the endpoint that deletes them a week later. Do not plan new automation around that call, and take it out of existing scripts before moving to 1.24.0 or beyond.

When a project needs several rows, the highest version decides. A tool that filters API keys and also renames Claude Tag Bundles needs 1.25.0, and that version is past the removal of the Admin API key delete endpoint.